`max_items` is an optional Number argument of the `anthropic_organization_users` data source in the Anthropic Terraform provider (public beta). It sets the maximum number of items to fetch. When the argument is left unset, or when it is set to 0, the data source fetches all items.

```hcl
data "anthropic_organization_users" "capped" {
  max_items = 25
}
```

The block above fetches at most 25 users.